At a university, a site administrator has given faculty editors rights to their own department pages and kept the home page for a small central team. Several editors now want to change content by describing edits to Claude, and she asks whether that route would let them do more than their accounts allow. The site runs on Adobe Experience Manager (AEM), and the editors want the Adobe Experience Manager plugin from the Claude marketplace. Its listing answers her question in one sentence: "All changes respect your AEM permissions." The statement covers all changes made through the plugin, which according to the listing can create, edit and publish pages and content fragments and generate renditions of assets. By that claim, the permissions she has set in AEM still apply to each editor's changes.